**Q: Which Abo Fles agent should look for bugs, and does it just list problems or suggest what to do about them?**

That job belongs to `abofles-analyst`, the Analyse agent in the Abo Fles plugin. The plugin's Claude marketplace listing assigns it to the side called Analyse, a side being the role an agent plays in the plugin. It finds bugs, risks and gaps, and it compares options. Its output goes beyond a plain list of problems: the findings come back ranked, and each one has a fix. This differs from the plugin's Verify-side reviewers, such as `abofles-cleancoder` and `abofles-data`, which return PASS or FAIL with evidence.